Care coordination and patient messaging triage is one of four use cases on Anthropic's healthcare solutions page. Anthropic says Claude can sort hundreds of patient messages a day in seconds. The description gives three actions: Claude identifies urgent issues, drafts responses for routine questions, and routes the rest to the experts. Triage here means sorting the incoming messages by what each one needs.